A release engineer, Kenji, is told his afternoon deploy broke search because errors began "just before" or "right after" it, depending on whose screen is consulted. He needs to establish the real order of events.

Two items in the `incident-investigate` checklist of Anthropic's claude-tag-oncall plugin apply. The first is clock and timezone: confirm that the dashboard, the alert, the deploy tool and the chat are all being read in the same timezone, because a one-hour offset manufactures false "just before" correlations.

The second is that deploy markers "lie a little". A marker reading "Deployed at 14:08" may record when the rollout started, while the last pod may have flipped at 14:20. To place the onset of a problem against a deploy, the checklist says to use per-version traffic share over time, which shows how much traffic each version served at each moment, and not the marker.